**Onboarding notes for a new teammate on the web-agent project**

Welcome. Our agent runs on the browser toolset in Anthropic's TypeScript SDK, which is in beta. Claude calls members (actions such as `navigate` or `read_console`), the SDK checks each call, and a driver carries it out in the browser.

**Reading for your first day.** Partner code on GitHub shows what others have built on these toolsets. Clone `browserbase/claude-cua-toolset` for the Browserbase toolset. In `browser-use/browser-use`, open `examples/integrations/toolsets-for-claude` for the Browser Use quickstart. In `e2b-dev/e2b-cookbook`, the E2B example is `examples/anthropic-computer-use-orangehrm-js`.

**Who covers what.** Keep this in mind if we ever swap our driver for a partner's.

| Partner | Browser toolset | Computer toolset (desktop) |
| --- | --- | --- |
| Browser Use | Yes | No |
| Browserbase (Stagehand driver) | Yes | No |
| Daytona | No | Yes |
| E2B | Yes | Yes |

**Our own driver.** `MyBrowser` subclasses `BetaAbstractBrowserToolset20260801`, implements `read_console`, and doesn't override `execute`. The debugging job builds it like this, passing `configs` in the options object:

```typescript
const browser = new MyBrowser(backend, {
  configs: { read_console: { enabled: true }, navigate: { enabled: false } }
});
```

Two behaviors follow. With `navigate` disabled, a call to it is refused by the SDK, so a breakpoint in our driver won't be hit. And `read_console` can be enabled only because the class implements it. Asking `configs` to enable a member that the class lacks is a configuration error unless the class overrides `execute`, so write the member first and enable it afterward.